# Design note: where to put skills for an agent built on the Claude Agent SDK

**Context.** Agent Skills add specialized capabilities that Claude invokes when they are relevant. Each one is a `SKILL.md` package made of instructions, descriptions and, optionally, supporting resources.

**Constraint.** Skills cannot be declared in application code. The Agent SDK lets you define subagents in the `agents` option, but it offers nothing comparable for skills, which must be created as files on disk. Deciding which skills an agent has is therefore largely a matter of deciding where files go.

**Available locations.** When `query()` runs with default options, the SDK loads two setting sources, user and project, where a setting source is a group of filesystem locations that the SDK reads. They make these placements possible:

- *Personal skills* go in `~/.claude/skills/`.
- *Skills for the working directory* go in `<cwd>/.claude/skills/`.
- *Skills shared across a repository* can go in `.claude/skills/` higher up, since every parent of `<cwd>` up to the repository root is included.
- *Skills kept in a separate directory* go in `<dir>/.claude/skills/`, with `<dir>` passed through `additionalDirectories` in TypeScript or `add_dirs` in Python. The SDK forwards those directories to Claude Code as `--add-dir`, which is why the project source covers them.

**Decision.** Common skills go in `.claude/skills/` at the repository root, so agents started from any subdirectory find them. A sibling directory with its own skills is passed as an added directory.

**Consequence.** With the `skills` option left unset, discovered skills are enabled and the Skill tool is available, just as in the Claude Code CLI. Adding a skill directory in one of these locations is enough to make it available to Claude at the next session startup.